`tags.claude_project[cost_code]` is a `group_by[]` value in the Usage and Cost Analytics API (beta header `analytics-usage-cost-2026-08-24`) that returns a row for every value of the tag. Its counterpart, the filter, begins with `tags[` instead of `tags.` and keeps only usage with one value:

```
group_by[]=tags.claude_project[cost_code]
tags[claude_project][cost_code][]=CC-4410
```

Replace `cost_code` and `CC-4410` with your own key and value, and leave `claude_project` as written. The filter exposes key and value in the URL, so request logs can capture both. Grouping exposes only the key, and it must respect the limits on grouping.